After an evening of web searches, the founder of a design studio still cannot tell whether the price she pays for her team's AI service is fair. She asks a friend why searching keeps coming up empty.

Tropic's listing in the Claude marketplace gives an explanation in its own words: "Software + AI pricing isn't public, so searching the internet won't tell you if you're overpaying. Tropic will." The argument is that prices which are not public cannot be found by a search. Tropic's claim that it can answer the question is followed by its method, which is to benchmark a buyer's pricing against $18B+ in verified technology transactions once Tropic is connected to Claude. The founder would make that connection through the "Add to Claude" option on the listing.